**Worked example: a request to Vapi's Composer**

Vapi's Composer is a Claude-powered AI agent that builds voice agents from plain-language requests. Claude's case study of Vapi gives this sample of what a user might type:

> "build me an outbound agent that qualifies real estate leads, transfers hot ones to my sales team, and logs the call in HubSpot"

**Tool selection.** Claude works with a tool suite that mirrors the full Vapi API. It selects and invokes the right tools and streams the results back.

**Filling gaps.** Inside the chat thread, Composer can search the web for missing prompt details or provision a new phone number.

**Approval.** Every action that mutates state comes with an approve/deny flow, so the user accepts or rejects the change.

**Testing.** Composer can run a simulation against a proposed change. Steps like this depend on well-formed tool calls. Vapi CEO Jordan Dearsley said that when Composer needs to update an assistant's prompt, add a new squad member, run a simulation or pull a call log, "Claude gets the schema right on the first try more consistently." He was comparing Claude with alternatives Vapi had tested, and the case study does not specify a model version.

**Returning later.** Because the loop is multi-turn and persists across sessions, the user can come back to the work. Composer can analyze a transcript or compute fleet-wide metrics such as p95 latency.

**Debugging.** When a call goes wrong, Composer can read the transcript, diagnose the cause, and suggest or directly apply a fix. The case study reported that this compressed hours of debugging into minutes. In one instance, a team member asked Composer to change an option that existed in Vapi's API but had no UI yet, and Composer updated it through the underlying API.